**What is CARTO? I saw it in the Claude marketplace but I'm not sure who it's for.**

CARTO appears in the Claude marketplace under the tagline "The Agentic GIS Platform". It is aimed at enterprise teams, and it brings them three things: spatial analysis, visualization, and geospatial application development. According to CARTO's listing, its Agentic GIS platform makes those capabilities available through the AI tools an organization already uses. For Claude, the connection is the CARTO MCP Server, which lets Claude run spatial analyses and work with maps and analytical workflows. The listing includes an "Add to Claude" link.